**`Remove-Item` with wildcard targets in Claude Code**

`Remove-Item` with a wildcard target is denied by Claude Code in every permission mode when the PowerShell tool is enabled. Claude Code doesn't ask you, and the denial happens before the auto mode classifier, the model that reviews actions in `auto` mode, sees the command. A wildcard target is a bare `*` or anything ending in `/*` or `\*`, including a glob under a shell variable. Each of these is denied:

```powershell
Remove-Item *
Remove-Item dist\*
Remove-Item $dir/*
```